`agent_toolset_20260401` is a toolset type listed in the `tools` array of a CreateAgent request in Claude Managed Agents (beta). Its `default_config` can set a default `permission_policy`, here of type `auto`. Its `configs` array addresses individual tools by `name`, and `"enabled": false` switches a tool off. This entry disables `web_fetch` and `web_search`:

```json
{
  "type": "agent_toolset_20260401",
  "default_config": { "permission_policy": { "type": "auto" } },
  "configs": [
    { "name": "web_fetch", "enabled": false },
    { "name": "web_search", "enabled": false }
  ]
}
```